**I remember reading that Anthropic's engineers doubled their merged PRs after adopting Claude Code. Was that the number?**

The reported figure was lower than a doubling. When Anthropic announced contribution metrics for Claude Code on January 29, 2026, it said that as Claude Code adoption had increased internally, it had seen a 67% increase in pull requests (PRs) merged per engineer per day. That number describes Anthropic's own engineering teams, which the company says use Claude Code extensively, and Anthropic credited contribution data with helping it quantify the impact. In the same announcement, Anthropic cautioned that pull requests alone are an incomplete measure of developer velocity.